An `--environment` dispatch is a way of starting a session from the terminal in a Claude Code self-hosted environment, a public beta on Team and Enterprise plans. Sessions in self-hosted environments check out repositories from GitHub or GitHub Enterprise Server. Those started with an `--environment` dispatch can also use another git host, subject to the requirements for starting a session with `--environment`.